Being the AWS admin at a ski-resort operator felt like enough authority to connect the account behind a lift-scheduling assistant to Anthropic. The engineer holds no admin role on the company's Claude Team plan, though, so he covers only half of the job.

Linking a cloud account in Anthropic's Verification Portal needs a role on each side.

On Anthropic's side, the person linking must be an Admin in the Claude Console, or an Owner or Primary Owner on a Claude Team or Claude Enterprise plan. That role is required in every organization that's linked to theirs in the portal.

On the cloud side, the requirement depends on the provider: an AWS account admin, a Google Cloud project owner, or an Azure directory admin and subscription owner.

At the resort, an Owner or the Primary Owner of the plan works in the portal and sends the setup commands to the engineer.